**Dynamic filtering, tool search and context editing**

Dynamic filtering has Claude write and run code that sifts web search results, or content from the web fetch tool, before that material enters the context window. The tool search tool trims tool definitions instead: Claude searches your tool catalog and loads just the definitions it needs. Context editing, a Messages API feature, works on history that is already present, clearing selected content such as old tool results or old thinking blocks as the conversation grows.